**`--model` and `--settings` for non-interactive fast mode on Agent Platform**

`--model` and `--settings` are the two flags that together turn on Claude Code fast mode, the faster and higher-priced configuration, in non-interactive mode on Google Cloud's Agent Platform. `--model` takes Opus 5.6 or Fable 5.2, and `--settings` carries the fast mode value:

```bash
claude -p "Summarize this project" --model claude-fable-5-2 --settings '{"fastMode": true}'
```

This run uses Fable 5.2, which needs Claude Code v2.1.322 or later. Outside the global region and the US or EU multi-region, the session runs at standard speed.